**Every attempt timed out: what does PHP code catch?**

After a timeout is configured on the HTTP client of the Claude API PHP SDK, the calling code needs a branch for the case where no attempt finishes in time. The SDK retries after a timed-out attempt, so the first timeout doesn't end the call while retries remain. When the last retry allowed by `maxRetries` has also timed out, the call throws. A queue worker that wants to reschedule the job at that point writes its `catch` block for `Anthropic\Core\Exceptions\APIConnectionException`.